Once a weather lookup has produced the string "15 degrees Celsius, partly cloudy", the application must send it to Claude and say which call it answers. The link is the `id` from Claude's `tool_use` block, copied into `tool_use_id`. The string goes in `content`, and the message that wraps it uses `"role": "user"`, not `"assistant"`. In the Claude Messages API the resulting block is a `tool_result`, written in Python as `{"type": "tool_result", "tool_use_id": tool_use.id, "content": weather}`.